A developer debugging prompts on Claude Haiku 5.5 may want to read a summary of what the model thought, the way Claude Haiku 4.5 provides it. By default there is nothing to read, because Claude Haiku 5.5 sends thinking blocks whose text is empty. One extra key in the adaptive thinking setting of the Messages API request brings summarized thinking back:

```json
"thinking": { "type": "adaptive", "display": "summarized" }
```

The key is `display`, and the value it needs is `"summarized"`.